Command files are Markdown files placed in `.claude/commands/`, for example `.claude/commands/deploy.md`. They are Claude Code's older format for custom commands, and they still work. A command file accepts the same YAML frontmatter as a skill's `SKILL.md`, with two exceptions: `name` and `paths` aren't supported. For new work a skill is the preferred choice, because a skill can also include supporting files such as scripts.